Tomás wrote a slash command for Claude Code that hands its work to a helper agent on a particular model. At his new employer that model is restricted, and he wants to know when his choice is not being honored.

Claude Code has told users about this since version 2.1.223 (August 6, 2026). That release added a warning that appears when the requested subagent model is restricted and the parent model, meaning the model of the session that started the subagent, runs instead.

The warning covers four sources of the request: workflow agents, forked skills, slash commands, and resumed background agents. When Tomás sees it after running his command, he knows the work is being done by the parent model. Running `claude --version` shows whether his install is recent enough to display it.